**A "new workspaces" panel full of old ones**

The admin homepage at a veterinary clinic chain has a panel for recently created Claude Enterprise projects. It shows the first five results of one request, and all five date from the company's first week on claude.ai.

List projects in the Compliance API sorts by creation date ascending, so the oldest projects arrive first. To show the newest, the developer pages through until `has_more` is `false` and takes the final entries.

The panel's file preview needs more care. List project attachments sorts by `created_at` ascending and breaks ties by `id`. For a project in the new projects experience, where Claude runs the work in remote sessions, attachments are sorted by file path instead of `created_at`. Position in that list doesn't indicate how recent a file is.